`get_organization_cost` is one of the tools in the ClickHouse connector for Claude, a Claude marketplace listing that connects Claude to a user's ClickHouse Cloud databases. Besides querying and exploring data, the connector lets the user review ClickHouse Cloud billing costs, and that review takes place through natural conversation with Claude.

```
get_organization_cost
```